Juno's voice and text agents, which run on Claude and serve people with chronic illness, share roughly 50 tools covering tasks like medication tracking and calendar management. A user can tell Juno they have taken their morning medications and have it update the log, or ask what they have missed. On a low-energy day, the user can have Juno reshape the calendar around the most important tasks and push the rest to later in the week.